# How to use Code Review's result in a Claude Approvals rule

Claude Approvals (public beta, for organizations on Team and Enterprise plans) includes `claude/code_review`, a classifier from Anthropic that tells an approval rule whether Code Review passed. A classifier is a named question about a pull request with a set list of answers. This one is prebuilt, so it is used by writing its name in the policy file, `.claude/approvals.yml`.

**1. Know the two answers.** The result depends on whether an Important finding remains open when a review has finished.

| Answer | Meaning |
| :- | :- |
| `pass` | The review finished and no Important finding is open |
| `fail` | The review finished and an Important finding is open |

**2. Decide where to name it.** `claude/code_review` can be read in any condition. It can also be listed under a rule's `advisory`, where a classifier decides nothing.

**3. Write the condition.** To make a rule depend on a passing review, compare the classifier with `pass`:

```yaml
if: "claude/code_review = pass"
```

The condition is true for as long as the answer is `pass`.

**4. Read severity when pass or fail is too coarse.** Writing `claude/code_review.severity` gives the severity of the review's open findings. Its possible values are `none`, `minimal`, and `high`.

**5. Choose who can clear a failure.** An answer of `fail` becomes `pass` when the Important findings are closed. The policy's `findings` lists name the people who can bring that change about, so add the reviewers who should have that ability to those lists.